**`ant` CLI 1.33.0 and memory stores**

`ant` CLI 1.33.0 is the earliest version whose worker can use memory stores while running on a work item's secret alone in a self-hosted Claude Managed Agents sandbox (beta). Version 1.32.0 is enough to run a session on the secret with no environment key, but memory stores need the later release. The secret, which Anthropic issues for a single session, does two jobs for the worker: it authenticates the worker, and it is required for mounting memory stores.